**Briefing: dates and first actions in a subpoena-triage memo**

*Subject: the subpoena-triage skill, litigation-legal plugin, Anthropic's claude-for-legal repository*

**Where to look.** The skill's triage.md opens with slug, date served, entity served, incoming file and classification (third-party-docs, third-party-depo, party, CID or grand-jury). It then covers key fields, categories sought, custodians/systems likely implicated, portfolio cross-check, scope and burden, privilege, the objections framework and the compliance plan. Deadlines and immediate actions come next, followed by the recommendation and citation verification.

**Dates to calendar.** All four come from the skill's Step 0 rule research:

- Response deadline
- Objection deadline, with rule and pinpoint cite
- Meet-and-confer date, typically before the objection deadline
- Production date

The first three carry the `[SME VERIFY]` tag, which asks a reviewer to confirm the rule, variant and computation for the forum and subpoena type. State variants and local rules differ.

**Checklist.**

- Legal hold issued; if not, run `/legal-hold [slug] --issue` with subpoena scope
- Outside counsel engaged
- Meet-and-confer scheduled
- Matter created in the log, usually yes for anything above the smallest third-party documents subpoena
- Insurance or cost-shifting analysis, if the burden is large
- Internal escalation

**Routing at hand-off.** Two classifications get special handling. The skill tells Claude to stop on a grand jury subpoena and flag it for escalation without standard triage. For a civil investigative demand (CID), Claude is to flag that regulator-specific norms apply and recommend outside regulatory counsel. In other cases it offers to create a matter, usually yes, since subpoenas are almost always material enough to track. When no legal hold has been issued with the subpoena's scope, the hand-off to `/legal-hold --issue` is immediate.